A product manager at a staffing firm has tried to sort applicants with if-then filters, and the filters keep missing judgment calls. He looks for a company that faced the same limit. In Anthropic's case study, Salim Jernite, Chief Product Officer at the frontline workforce management platform Fountain, described it. Fountain set out to reduce the manual effort required to screen, onboard and support high volumes of frontline workers. "Our goal was to automate tedious tasks that were too nuanced for rules-based systems, such as evaluating candidate fit, interpreting worker feedback, and resolving support issues, all while ensuring compliance and accuracy," Jernite said. Fountain evaluated multiple AI models for this work and selected Claude as the foundation of its AI-native strategy.